**Troubleshooting: location use was disabled, but Claude for Work still seems aware of a region**

*Symptom.* An administrator disabled location data for features like web search in the Enterprise Plan settings or Team Plan settings, or a team member disabled it for themselves in their own settings. Someone then asks why Claude still shows features according to region, and whether the setting failed.

*Explanation.* Those settings govern only the optional use of location, which exists to enhance product features like web search. Anthropic's commercial products have a second, mandatory use of location that the settings leave in place.

| | Optional use | Mandatory use |
|---|---|---|
| Purpose | Enhancing features like web search | Security and anti-abuse |
| Level of detail | City/region | Country/region |
| Input | IP address | IP address and other signals |
| Can it be disabled? | Yes, by an administrator or a team member | No |

Showing users the features available in their region is one of three reasons for the mandatory inference. The other two are ensuring that usage of Claude complies with Anthropic's terms and preventing abuse.

*Resolution.* No further toggle exists for the country/region inference. It cannot be turned off because it is necessary to protect Anthropic's users and business. An administrator or member who wanted to stop location from enhancing web search has already used the right control.